`Authorization` and `authorization` count as one header name in a Claude Tag Bundle credential, so listing both is a repeat, which isn't allowed. Every name beginning with `Proxy-` is off limits, as are `Host`, `Connection`, `Keep-Alive`, `Content-Length`, `Transfer-Encoding`, `TE`, `Trailer` and `Upgrade`. In the beta Claude Tag API for Claude Enterprise organizations, these limits govern the `headers` list of the `bearer` credential type.